A freelance photographer keeps scans of gear receipts and wants them stored with the matching purchases in his accounting records. He once attached the wrong file to an expense, so he also wants to know whether an attachment can be retrieved or removed through Claude.

Meridian Connector for QuickBooks, the Claude marketplace plugin for QuickBooks Online, lists four attachment and upload tools. Two concern uploads: `create_attachment_upload` and `create_payload_upload`. Two act on attachments: `get_attachment` and `delete_attachment`. The listing says the connector can upload and attach receipts and supporting files to QuickBooks transactions. For the photographer's wrong-file problem, the tools named for fetching and removing an attachment are `get_attachment` and `delete_attachment`.